Response time matters to the product manager of a car-dealership chat assistant, so he hesitates when an engineer proposes that Claude fetch tool definitions only when needed. The assistant runs on the Claude API with 40 tools for inventory, financing quotes and test-drive bookings. What would the change cost, and what would it buy?

The proposal describes tool search on Claude Platform, where definitions marked `defer_loading: true` stay out of the context window until Claude finds them through a tool search tool. The cost is a small amount of latency: one extra turn to look a tool up. The gain is a large drop in baseline context usage, meaning the tokens that are occupied before the conversation gets going.

With 40 tools, most of them unneeded on a given turn, the dealership assistant fits the profile for that trade: 10 or more tools, few used at once.